# `SDKError`, `AuthResult` and `MeetingStatus` compared

The Zoom Meeting SDK for Windows reports state through three sets of named values, each with its own prefix. The lists below are those in the Meeting SDK Windows reference of the Zoom plugin, in Anthropic's knowledge-work-plugins repository.

| Type | Prefix | What it describes | Values listed |
|---|---|---|---|
| `SDKError` | `SDKERR_` | Error codes | 12 |
| `AuthResult` | `AUTHRET_` | Authentication results | 4 |
| `MeetingStatus` | `MEETING_STATUS_` | Meeting status | 8 |

**`SDKError`.** Success is `SDKERR_SUCCESS`. Problems with the call itself appear as `SDKERR_INVALID_PARAMETER`, `SDKERR_WRONG_USAGE` or `SDKERR_TOO_FREQUENT_CALL`, the last meaning that an API was called too frequently. `SDKERR_UNINITIALIZE` says the SDK is not initialized, `SDKERR_UNAUTHENTICATION` says it is not authenticated, and `SDKERR_NO_PERMISSION` signals a lack of permission. Absent devices produce `SDKERR_NO_AUDIODEVICE_ISFOUND` or `SDKERR_NO_VIDEODEVICE_ISFOUND`. The remaining codes are `SDKERR_INTERNAL_ERROR`, `SDKERR_SERVICE_FAILED` and `SDKERR_MEMORY_FAILED`, which marks a failed memory allocation.

**`AuthResult`.** `AUTHRET_SUCCESS` means that authentication succeeded. The three failures are `AUTHRET_KEYORSECRETEMPTY` for an empty key or secret, `AUTHRET_JWTTOKENWRONG` for an invalid JWT token, and `AUTHRET_OVERTIME` for an operation that timed out.

**`MeetingStatus`.** With no meeting, the status is `MEETING_STATUS_IDLE`. Connection changes show as `MEETING_STATUS_CONNECTING`, `MEETING_STATUS_RECONNECTING` and `MEETING_STATUS_DISCONNECTING`. An app that is waiting for the host has `MEETING_STATUS_WAITINGFORHOST`, and one that is in the meeting has `MEETING_STATUS_INMEETING`. The other two values are `MEETING_STATUS_FAILED` and `MEETING_STATUS_ENDED`.